**Q: I set up our company's Claude API account last week, and now two more developers are joining the project. I assumed they'd have to be set up somewhere completely separate. Is that right?**

No separate place is needed. An organization building with the Claude API adds users to its team in the Claude Console, which is the same place where the organization's account lives. Go to the Claude Console and add the two developers to your team there.

The Claude Console also handles the other setup work for a Claude API project: creating API keys, setting up billing, and experimenting with Claude on the Workbench. Your organization's access to the Claude API is subject to Anthropic's Commercial Terms of Service.